A logistics-analytics vendor uses Claude Models on Google Cloud (Google managed), and one linked project carries traffic for all of its clients. An admin has the Platform Zero Data Retention terms open in Anthropic's Verification Portal and expects that accepting will switch things on for the right clients straight away.

Two cautions apply before she accepts these terms, which let a company offer zero data retention (ZDR) to its own customers. First, on any cloud platform the company contacts its Anthropic account team before accepting, because the team might need to set up access. The vendor shouldn't assume that ZDR is on until the team confirms it.

Second, on Claude Models on Google Cloud (Google managed), accepting can give ZDR to a whole linked project. ZDR is meant only for eligible business customers, so the vendor first works out which projects to keep it off.